Hana coordinates volunteers for a food bank and needs a planning meeting with two colleagues next week. She would like Claude to find a slot that works for everyone and then put it on the calendar with invitations.

The Spark plugin from the Claude marketplace handles the two halves differently. Claude can look up calendar events and find mutual availability with teammates. Changing the calendar is a separate matter: creating, updating, deleting and RSVPing to events, and inviting or removing attendees, all require send access. Send access is the level that Hana must enable herself for the account in Spark Desktop > Settings > AI Agents. Without it, Claude cannot create the event or invite her colleagues.